**Question:** How is "no budget" spelled when updating a Claude Managed Agents deployment? Our services use several SDKs, and we may want the cap back next month.

**Answer:** Send `"budget": null`. You can set a budget on the deployment again later. Sessions differ here: removing a session's budget is one-way, so don't apply this habit to sessions. The forms for this beta feature:

| Client | Form |
| --- | --- |
| Python | `budget=None` |
| TypeScript | `budget: null` |
| Ruby | `budget: nil` |
| Go | `Budget: param.NullStruct[anthropic.BetaManagedAgentsBudgetLimitParam]()` |
| Java | `.budget(Optional.empty())` |
| C# | `Budget = null` |
| PHP | `requestOptions: ['extraBodyParams' => ['budget' => null]]` |
| Rust | `.budget(Nullable::Null)` |
| CLI | `--budget null` |

Budget changes on a deployment reach only the sessions it starts afterward.